Team, Enterprise and API are the account types that Anthropic lists for a Claude Code change aimed at IT and admins. That change, posted on the claude.com changelog, gives admins a way to cap Claude Code's effort level and keep spend predictable, and it takes the form of the setting `maxEffortLevel`.